**Our team's Claude Code traffic reaches Bedrock Mantle through a gateway that someone else runs. I keep hitting a 400 that names my model. Should I keep guessing at IDs until one works?**

There's no need to guess. Ask the gateway's operator which model IDs to use, which is the fix when Claude Code connects through a gateway.

The error itself, a `400` naming the model ID, means that the model isn't served on the Amazon Bedrock Mantle endpoint. Mantle's lineup is separate from the standard Amazon Bedrock catalog, so inference profile IDs like `us.anthropic.claude-sonnet-4-6` fail there. The other remedies, choosing a Mantle-format ID or running Mantle alongside the Invoke API, are for connections that have no gateway.